**Streaming from Foundry in asynchronous Python**

An asynchronous Python program that wants Claude's text from Foundry piece by piece uses the async forms of two statements. Where synchronous streaming has `with` and `for`, this version has `async with` to open the stream and `async for` to walk through `stream.text_stream`, printing each piece. The Anthropic Python SDK call behind it is `client.messages.stream` on an `AsyncAnthropicFoundry` client, here requesting `claude-sonnet-5-6` with `max_tokens=1024`.

```python
import asyncio
from anthropic import AsyncAnthropicFoundry

async def main():
    client = AsyncAnthropicFoundry(api_key="...", resource="my-resource")
    async with client.messages.stream(
        model="claude-sonnet-5-6",
        max_tokens=1024,
        messages=[{"role": "user", "content": "Hello!"}],
    ) as stream:
        async for text in stream.text_stream:
            print(text, end="", flush=True)

asyncio.run(main())
```